A chief of staff was deciding how to organize a major product overhaul and leaned toward a large steering committee with several rounds of sign-off. monday.com's experience points the other way. During its agent-first rebuild around Claude, six things were moving simultaneously: direction, UX, technology, pricing, the trust model, and the company's own definition of good. The lesson its team drew, published in Anthropic's August 20, 2026 article, is that small teams move faster when everything is changing at the same time. In the team's view, layers of stakeholders would lose that much detail. Small teams that had clear ownership and fast decision rights stayed close to it. The chief of staff redrew the plan around a few small groups, each able to make its own calls.